**Q: I'm new to Anthropic's Sandbox Runtime. What do `ignoreViolations` and `enableWeakerNestedSandbox` do?**

Both are configuration options of Anthropic Sandbox Runtime (`srt`), the tool that enforces filesystem and network restrictions on processes at the OS level.

`ignoreViolations` takes an object. Each key is a command pattern, and each value is an array of paths where violations should be ignored for that pattern.

`enableWeakerNestedSandbox` is a boolean that defaults to false. Turning it on enables a weaker sandbox mode meant for Docker environments, so unless you set it, srt does not use that weaker mode.